**We picked "Hosted on Azure" for Claude in Microsoft Foundry, so I assume HIPAA is purely between us and Microsoft and we don't need an agreement with Anthropic?**

You do need one. Microsoft Foundry has two hosting options for Claude models, Hosted on Azure and Hosted on Anthropic, and either requires a BAA with Anthropic. Under both options, Anthropic's API accessed through Microsoft Foundry is a HIPAA Eligible Service as long as you have the HIPAA configuration enabled.

That eligibility has limits for anyone running Claude Desktop on third-party (3P) against Foundry. Claude Code and Cowork through Microsoft Foundry aren't Eligible Services, even with the HIPAA configuration enabled, so protected health information (PHI) must stay out of those sessions. Anthropic's Trust Center has more detail on implementation.